**Picking up after a setup run that failed**

A furniture retailer's first attempt to install an MCP tunnel for Claude Enterprise failed. Afterwards the developer learned that the warehouse network sends outbound traffic through an HTTP forward proxy. He wonders what he must bring to the second attempt.

He needs the files that he already wrote for this install. On Helm, that file is `values.yaml`. On Docker Compose, the files are `docker-compose.yaml` and `.env`. The same applies to a stack that is already running and now has to move behind a forward proxy. The proxy's address goes into `values.yaml` or `docker-compose.yaml` as `HTTPS_PROXY`.

The order differs for the retailer's second warehouse, where nothing is installed yet. For a new install, the forward proxy setup comes first, before the Helm setup or the Docker Compose setup starts. The step that writes the proxy's address is skipped while the install's own files don't exist.